Building a record of accomplishments out of work a person is already doing is the stated purpose of a product that draws on Slack, GitHub, Linear and meetings. After connecting to those, it determines what the person worked on, which decisions they made and what changed because of them. That product is Find Your Great, whose Claude marketplace entry carries the line "Understand your work impact — ask about what you actually did, decided, and changed."